`CCR_SESSION_ACCOUNT_EMAIL` gives a wrapper script on a Claude Code self-hosted runner the session creator's email. The runner extracts it from the session token's `act.email` claim without verifying the signature, which makes it suitable for labelling, such as commit trailers. When the email gates credential issuance, verify the token and read the claim from it instead. The variable is unset when the token has no creator email, for example in sessions your organization's service identity creates. Treat the value as personally identifiable information. Self-hosted environments are in public beta on Team and Enterprise plans.